**Telling Claude which subagent to continue (Claude Agent SDK)**

After a first query has yielded a session ID and a subagent's ID, the second query has to say which subagent should carry on. You state this in plain words, by placing the agent ID in the text of the request. The session ID travels separately as the `resume` option, while the agent ID belongs in `prompt`. In this Python call, `AGENTS` is the dictionary of custom agent definitions shared with the first query.

```python
query(
    prompt=f"Resume agent {agent_id} and list the top 3 most complex endpoints",
    options=ClaudeAgentOptions(
        allowed_tools=["Read", "Grep", "Glob", "Agent"], agents=AGENTS, resume=session_id
    ),
)
```